No per-tool login is required when a user queries Celayix workforce management data from an LLM through the hosted Celayix MCP server, because sessions are generated automatically. The user supplies a credential one time: an MCP token that comes from the Celayix Token API. This is how authentication works in the Celayix plugin, found in the Claude marketplace.